**Code review: a self-delegating research agent (Claude Managed Agents beta, Python SDK)**

The change under review creates a coordinator, an agent that delegates sub-tasks within one session, whose roster of delegates contains only itself.

```python
agent = client.beta.agents.create(
    name="Research assistant",
    description="Researches a question end to end.",
    model="claude-opus-5-6",
    system="You are a research assistant.",
    tools=[{"type": "agent_toolset_20260401",
            "default_config": {"permission_policy": {"type": "auto"}}}],
    multiagent={"type": "multiagent_20261001",
                "subagents": {"type": "enabled", "predefined_agents": [{"type": "self"}]},
                "workflows": {"type": "enabled"}},
)
```

**The `multiagent` argument is right.** The type `multiagent_20261001`, enabled `subagents` with `{"type": "self"}` under `predefined_agents`, and enabled `workflows` form the standard self-delegating shape, passed beside `name`, `description`, `model`, `system` and `tools`.

**The prompt says nothing about delegation.** Add guidance such as: "When a request splits into independent sub-questions, delegate each to a copy of yourself, one self-contained task per copy, then verify and combine their reports."

**Workflows are on, with no rule for using them.** A workflow run processes many-piece work better than a roster. Since this setup keeps dynamic workflows enabled, the prompt should name the trigger for a run: "When a request needs dozens of sources read, start a workflow run that reads them in parallel and combines the findings."

**Web tools are not listed.** Research needs the web, so enable both tools explicitly:

```python
tools=[{"type": "agent_toolset_20260401",
        "default_config": {"permission_policy": {"type": "auto"}},
        "configs": [{"name": n, "enabled": True} for n in ("web_fetch", "web_search")]}],
```

After this edit, the toolset names `web_fetch` and `web_search` and keeps the `auto` permission policy as its default.